Losing a request's data after a bucket outage is avoidable if you act quickly and leave your workspaces where they are. Anthropic retries a write that your bucket didn't accept, so fixing the bucket gives the retry somewhere to land. Finish the fix within about 46 hours of the request, and keep every workspace on that same bucket. Missing either condition can cost you that data. These rules apply to customer-owned storage in Enterprise Frontier Safeguards (EFS), a beta feature that places Sealed Safety Data in your own cloud account.